# Code review: adding a Claude client with the Anthropic SDK for TypeScript

**Pull request summary from the author:** "This adds a shared Claude client. I plan to import it in our web front end and test it in our Jest suite, which uses the `"jsdom"` environment."

```js
import Anthropic from '@anthropic-ai/sdk';

const client = new Anthropic({
  apiKey: process.env['ANTHROPIC_API_KEY'],
});
```

**Comment on the import (approved).** This form is right. `@anthropic-ai/sdk` provides the client class as its default export, and `new Anthropic(...)` creates an instance.

**Comment on `apiKey` (optional).** The line is correct but redundant. When `apiKey` is not passed, the Anthropic SDK for TypeScript uses the `ANTHROPIC_API_KEY` environment variable. As long as that variable is set, you can delete the option or keep it for readability.

**Comment on the front-end plan (blocking).** This client will not work in a web browser as written, because the SDK turns browser use off by default. That default exists to keep secret API credentials from being exposed. The only way to enable browser support is to set `dangerouslyAllowBrowser` to `true` explicitly. Since our key is a secret, I would rather keep this module on the server than opt in.

**Comment on the tests (blocking).** The SDK supports Jest from version 28 onward, but only with the `"node"` environment. The `"jsdom"` environment is not supported at this time. Please run the tests that load this client under `"node"`, and confirm that our Jest version is 28 or greater.